# Worked example: a changelog coordinator limited to two known workers

A team using Claude Managed Agents (beta, header `managed-agents-2026-04-01`) wants a coordinator, the agent that delegates work within a session, to draft changelogs with help from two existing agents: a diff reader and a ticket summarizer. The list of agents that a coordinator may call is its roster.

**Step 1: attach the roster to the agent.** The team updates the coordinator's `multiagent` setting, which is a top-level agent field, and afterwards starts a session that references the coordinator. Neither `sessions.create()` nor `tools[]` is a place for the roster.

**Step 2: inspect the workers.** The ticket summarizer was once a coordinator itself and still has `multiagent` set. Rostering it makes the coordinator's update fail with a validation error, because delegation goes only one level deep and belongs to the session's coordinator alone. The error occurs with either `multiagent` type, and disabling workflows on the summarizer does not avoid it. The team rosters a summarizer that has no `multiagent` setting.

**Step 3: restrict delegation to those two workers.** The coordinator uses the `multiagent_20261001` type, on which `subagents` and its `inline_agents` both start out enabled. Left alone, the coordinator could hand work to agents that it defines itself. Two settings look similar and behave differently:

| Setting | Value | Roster | Self-defined agents |
|---|---|---|---|
| `subagents.inline_agents` | `{"type": "disabled"}` | kept | stopped |
| `subagents` | `{"type": "disabled"}` | turned off | stopped |

Since the diff reader and the summarizer must stay reachable, the team picks the first row. An agent that also has dynamic workflows turned on needs the same restriction under `workflows`, with its workers listed in `workflows.predefined_agents`.